**New here. What does a bare-minimum cURL command to upload a plugin for my organization look like?**

Call the Plugins API's Create Plugin endpoint with an Admin API key that has the `write:plugins` scope:

```bash
curl https://api.anthropic.com/v1/organizations/plugins \
    -H 'Content-Type: multipart/form-data' \
    -H 'anthropic-version: 2026-10-21' \
    -H "Authorization: Bearer $ANTHROPIC_API_KEY" \
    -F 'files[]=@/path/to/file'
```

The part must be named `files[]`, because plain `files` is not read. The upload must include the manifest, `.claude-plugin/plugin.json`, so a single file should be a `.zip` or `.plugin` archive holding everything. The `anthropic-beta: ce-plugins-2026-09-01` header is optional, but a request without it must send `anthropic-version`. Access is limited to Claude Enterprise organizations, excluding Claude Platform (Claude Console) organizations and those with HIPAA readiness enabled.